**My colleague says Claude remembers things about her between chats, but on my university account it doesn't seem to. Is something broken?**

Possibly nothing is. Claude's memory, the feature that takes notes on what you tell Claude and brings them into later chats, can be off for a given user. One reason is that the user's institution has turned it off. The on-by-default setting applies to personal plans. To check your own case, ask Claude in a chat to tell you if its memory is turned off. If it is, you can still keep context from one chat to the next by managing it yourself in a folder of files that Claude can open.